Fewer tokens, less back-and-forth, and reliable code that matches the way a team really builds its software: these are the benefits promised in one Claude marketplace listing. The listing attributes them to context being prepared on the server, where it is ranked, compressed and assembled before a coding agent receives it. The plugin that claims these results is Unblocked.